**Worked example: a workspace that defaults to US inference but permits global**

A team using the first-party Claude API wants requests in one workspace to run on US infrastructure unless a caller asks otherwise. Two workspace settings express this. `allowed_inference_geos` limits the geographies in which the workspace may run model inference, and `default_inference_geo` supplies the value when a request leaves out `inference_geo`.

The team allows both `"us"` and `"global"` and makes `"us"` the default. That choice is valid because the default has to be a member of the allowed list.

There are two ways to apply it. Through the Admin API, both fields go inside the `data_residency` object of a Create Workspace or Update Workspace request. In the Claude Console, someone with a suitable role opens `platform.claude.com/data-controls/residency`, selects the workspace, sets the **Allowed** and **Default** dropdowns under **Inference geo**, and clicks **Save** followed by **Confirm**. Menus that are missing or disabled can signal a role without that permission, and an organization admin can step in.

Messages API requests to `claude-opus-5-6` then resolve as follows:

| Request | Outcome |
| --- | --- |
| No `inference_geo` | The default `"us"` applies. |
| `inference_geo: "us"` | Inference runs only in the US. |
| `inference_geo: "global"` | The request overrides the default with another allowed geo. |

Later the team narrows the allowed list to `"us"` with an Update Workspace request that includes only `allowed_inference_geos` in `data_residency`. The omitted `default_inference_geo` retains its value, `"us"`. From then on, a request for `"global"` receives a 400 error, since that geo is no longer allowed.